# Decision guide: add or replace costs across Claude Agent SDK calls

Each `query()` call in the Claude Agent SDK reports `total_cost_usd` on its result messages. Whether an app should add those values across calls depends on whether the calls share a session.

**The calls are independent (no `resume` or `continue` option).** Add them. A call's results know only about that call, so the app sums the last total from each one.

**The calls resume the same session.** Replace the stored value. Claude Code saves session totals to the transcript on a normal process exit and restores them for a later call that resumes or forks the session. The newest result is the session total, and summing would double-count the restored spend.

**The calls resume a session on Claude Code older than v2.1.277.** In those versions a session resumed through the SDK or `claude -p` began its totals at zero, so results covered only their own call and left out earlier spend.

For the independent case in TypeScript, keep one value per call:

```typescript
let totalSpend = 0;

for (const prompt of prompts) {
  let callCost = 0;
  try {
    for await (const message of query({ prompt })) {
      if (message.type === "result" && message.total_cost_usd > 0) {
        callCost = message.total_cost_usd;
      }
    }
  } catch (error) {
    console.error(`Call failed: ${error}`);
  }
  totalSpend += callCost;
}
```

Inside a call the code overwrites `callCost`, because a call can yield several results and each holds that call's running total. The `> 0` test ignores a zeroed result from a crash. This pattern is for single message input mode; in streaming input mode, `/clear`, `/reset` and `/new` restart the running totals.

Whichever branch applies, the combined figure remains a client-side estimate.